**Turning off one helper from the terminal**

While recording a tutorial video, Mei wants Claude Code to search the code in the main conversation, where viewers can follow along, and not pass the search to a separate helper. She would rather type an option at launch than open a settings file.

The helper is Explore, a built-in Claude Code subagent that searches and analyzes codebases in its own context window. A specific subagent can be disabled from the command line with the `--disallowedTools` flag:

```bash
claude --disallowedTools "Agent(Explore)"
```

The value has the format `Agent(subagent-name)`, with the name matching the subagent's name field. The flag is an alternative to listing the same rule in the `permissions.deny` array in settings, which stops Claude from starting built-in or custom subagents with the Agent tool.